**Adding MCP tools partway through a Ruby tool runner conversation**

Bringing an MCP server's tools into a running conversation takes two pieces in the Anthropic Ruby SDK's beta tool runner: a toolset definition and an entry for the server. `#add_tools`, which needs `betas: ["inline-tools-2026-09-15"]`, delivers only the first piece, the `mcp_toolset` definition. It leaves the server list alone, so the server must be present separately in the `mcp_servers:` parameter.